Live previews in Claude Managed Agents, which let a client render output while the model is still generating, have a narrow scope: one thread, text only. A connection previews assistant text on the thread that it is reading and nothing else. Tool use, tool results and MCP results are never previewed. Activity on a different thread, such as a subagent's child thread when the connection is the session-level stream, is never previewed on that connection either.